**Famous case, disputed meaning. Which reading does `/law-student:case-brief` give?**

The majority one, with a flag. For a case with famous but contested interpretations, the case-brief skill in the law-student plugin of anthropics/claude-for-legal tells Claude to give the majority reading and attach this tag:

```
[VERIFY: check your casebook and professor's framing]
```

The tag sends you to your casebook and to the way your professor framed the case. It is part of the skill's confidence discipline, which rests on the idea that getting a holding, rule or line of reasoning wrong turns a student's outline into a false map.